**Slotting an effort change into the middle of old history**

Splicing an effort `system` message between turns that the Claude API has already received is a mistake on models with preserved thinking, because the thinking blocks following it become invalid. Relocating or dropping the message in a later request has the same result. What the API then does with the invalidated blocks depends on `prefix_mismatch_behavior`. Correct use of per-message effort (beta, select models) adds the message behind all previously sent content and never shifts it.